Who owns a Salesforce contact, where the lead came from, and what sits in custom fields are left to the user: `OwnerId`, `LeadSource` and custom fields are never written. What does get written is a set of four fields. Every new contact gets an `Email`, which serves for lookup and dedupe. `FirstName` is filled from a signature or calendar invite when one supplies it, alongside `LastName`. `AccountId` is filled only if an existing Account clearly matches the email domain, and a blank value is reported to the owner. These are the `Contact` rules of `crm-autopilot`, a skill in Anthropic's small-business plugin.